Scrolling through autocomplete suggestions, the author of a live sports-recap widget tries to work out which C# methods give her Claude's output piece by piece and which make her wait. She has begun keeping a handwritten list.

The naming rule in the Anthropic C# SDK makes the list unnecessary. A streaming method, one that returns a stream of response chunks, always has a `Streaming` suffix in its name. The suffix is there even when the method has no non-streaming variant. For Messages, the pair is `client.Messages.Create` and `client.Messages.CreateStreaming`.

These streaming methods return `IAsyncEnumerable`, so the widget iterates over them asynchronously:

```csharp
await foreach (var message in client.Messages.CreateStreaming(parameters))
{
    Console.WriteLine(message);
}
```

Underneath, streaming methods generally correspond to SSE (server-sent events) or JSONL responses.